A custom worker for self-hosted Claude Managed Agents (beta) is one you implement by calling the Environments Work endpoints directly. It inherits the jobs that the SDK workers otherwise perform. Among them, it acknowledges each work item, sends heartbeats, downloads the agent's skills, and stops the item at the end. The worker code in the SDK repositories serves as a reference: `src/anthropic/lib/environments` for Python, `src/lib/environments` for TypeScript, and `lib/environments` for Go.